Three people write for a refugee support center, and it shows. One says "clients", another says "neighbors", and their donation requests differ in tone. The center has never written down a house style.

The `/org-voice-guide` skill in Claude for Nonprofits, used in Claude Cowork, produces a voice guide for cases like this. A voice guide sets down an organization's writing style and tone, what it calls the people it serves, and how it asks for support, so every draft sounds like the organization, whoever writes it. Claude first looks for an existing guide. Finding none, it builds one from the center's existing materials and asks questions to fill in the rest. Claude also marks which guidelines are its own suggestions, so the three writers can tell those apart from the others.